A business reporter covering footwear brands is puzzled that Nike's "second quarter" results seem to describe autumn. She wants to know which months each of the company's quarters covers before she files her piece.

According to the workflow in the earnings-analysis skill, part of the earnings-reviewer plugin in Anthropic's anthropics/financial-services repository, Nike's fiscal year ends in May. Its quarters run Q1=Jun-Aug, Q2=Sep-Nov, Q3=Dec-Feb and Q4=Mar-May. Nike's Q2 therefore covers September through November, while a calendar-year company's Q2 covers April through June.

The workflow lists Nike among its common fiscal year patterns in the step where Claude, having found the latest quarter by search, is told to understand the company's fiscal year so that it interprets the quarter correctly. It also notes that many companies state their fiscal year in the header of the earnings release.